clay-to-deepline is the migration skill in the Deepline plugin on the Claude marketplace. It moves a customer's tables and workflows to Deepline, working from a CSV, a shared template, screenshots or pasted column settings. Before running anything, it drafts Deepline Plays and identifies logic that is missing.